# Questions and answers: where Claude reached inside Syracuse University

These answers draw on Anthropic's case study of Syracuse University, which gave Claude licenses to all students, faculty and staff in October 2025.

**Did senior leaders use Claude themselves?**
Most did. The case study counted 123 active users among the 139 people on the university leadership team.

**Was Claude connected to security systems?**
Yes. One project connects Claude to the university's security infrastructure, which takes in roughly a terabyte of log data each day. Andrew Joncas, Assistant Vice President of Enterprise Data and AI, said, "We're just taking all the data, putting AI in front of it, and getting results in minutes."

**What changed for staff who had relied on IT?**
One staff member described being able to convey an idea directly, without waiting for an IT team to implement it, and put it this way: "I can now make my vision happen."

**How did the Chief Digital Officer judge whether the rollout was working?**
Jeff Rubin, Senior Vice President and Chief Digital Officer, pointed to three examples from different roles. A professor redesigned an exam and scores jumped 12 points. A budget officer finished in minutes what had taken hours. A dean pulled a donor report that used to take two weeks. Of moments like these, Rubin said, "that's when you know it's working."